A data engineer named Tomás has Claude Code running a workflow in which several agents work at once, each migrating a different table. Halfway through, he learns that one table was retired last week. The agent handling it is wasting effort, but the other agents are doing useful work that he doesn't want to lose.

This case was covered in Claude Code 2.1.333, released November 30, 2026. That version gave Claude the ability to stop one running agent of a workflow while the other agents continue. Tomás can tell Claude which agent is working on the retired table and ask for that one to be stopped. The remaining agents in the workflow carry on with their tables. Running `claude --version` shows whether his installation includes the change.